**Headers accepted by List Message Batches**

`anthropic-version` and `anthropic-workspace-id` are the two header parameters of the Claude API's List Message Batches endpoint, `GET /v1/messages/batches`. Both are strings, and both are optional. A typical curl call to `api.anthropic.com` sets `anthropic-version` to `2026-10-21`, while the equivalent call on Claude Platform on AWS also includes `anthropic-workspace-id`:

```bash
-H 'anthropic-version: 2026-10-21'
-H "anthropic-workspace-id: $ANTHROPIC_AWS_WORKSPACE_ID"
```